**Does order matter when I temporarily boost a Claude Enterprise responder's monthly cap in Python? My draft sets the new amount, then looks up the limit.**

Swap the two. With the Spend Limits API you read and record the current cap before writing, because that recorded value is what you restore when the incident closes.

```python
client = anthropic.Anthropic()

recorded = [
    row.amount
    for row in client.beta.organization.spend_limits.effective.list(
        user_ids=["user_01AbCdEfGh"], period=["monthly"]
    )
    if row.scope.type == "user"
]

client.beta.organization.spend_limits.set(
    scope={"type": "user", "user_id": "user_01AbCdEfGh"},
    amount="500000",
    period="monthly",
)
```

Both methods sit under `client.beta` in the Python SDK and need an Enterprise Admin API key: `read:spend_limits` for the lookup, `write:spend_limits` for the raise. Gate the whole sequence on your incident management system.